**Don't record every quiet session as a success**

A client that marks a task complete as soon as the agent stops can miscount refused turns on Claude Managed Agents (beta). Part of the difficulty is that a refusal giving no details may resemble a normal end of turn. The check belongs on the `session.status_idle` event, and a match in just one of two fields is enough: look at the type of `stop_reason` and the type of `stop_details`, and treat the value `refusal` as a refused turn.